**I searched my agent's definition for the network limit and the spending cap and found neither. Where do the Managed Agents security settings actually live?**

They are spread over several objects in Claude Managed Agents (beta), which is why one definition doesn't show them all:

| Object | Setting |
| --- | --- |
| Environment | `networking.type` |
| Each environment variable credential in a vault | `injection_location`, `networking` |
| Each web tool | `allowed_domains` |
| Each tool | `permission_policy` |
| Agent toolset | `default_config.enabled` |
| Each session and each deployment | `budget` |

So the network limit you were after belongs to the environment, and the spending cap goes on sessions and deployments, with its amount in cents. On Amazon Bedrock, some of these settings are unavailable or have other defaults, so check the differences if you run there.